Every time his team ships a plugin fix, Tomás edits the Claude Desktop configuration by hand to paste in a new commit SHA, the hash that pins one version of a repository.

Two changes to the managed key `allowedPluginMarketplaces` removed that chore for some marketplaces. In Claude Desktop v18.57950.1 (2026-12-08), a marketplace in a private repository that has a credential and installs automatically no longer needed a commit SHA, and it followed the newest version. In v19.9903.0 (2026-12-10), automatic entries on your own server, and for four of Anthropic's marketplaces, also installed without a commit SHA and followed the newest version.

Tomás's private repository has a credential and installs automatically, so he can drop the SHA. For an experimental marketplace on his own server, he sets `installationPreference` to `available`, which keeps it from installing.